Bethany Miles, Chief AI Officer at Advantage Solutions, gave the reasoning behind the company's effort to shorten time to first shift for new hires, a project that uses Claude Code. "There's a gap between saying yes to Advantage and starting your first shift, and we want to close it," she said in Anthropic's case study. In her view, getting someone trained and onto the store floor earlier benefits both that person and the way Advantage serves its clients.